The Life Sciences Marketplace for Claude Code, in the GitHub repository anthropics/life-sciences, has removed four of its skills. Under the heading Removed Plugins, the README names them as `instrument-data-to-allotrope`, `nextflow-development`, `scvi-tools` and `single-cell-rna-qc`. The skills listed as available are Clinical Trial Protocol, Scientific Problem Selection, Clinical Trial Forecast and Binder Gauntlet.